**I'm new to all this. I started the autonomous coding demo from Anthropic's claude-quickstarts repo for the first time, and it's just sitting there. Did I break something, or is it frozen?**

An apparent hang on the first run is normal, according to the README of the Autonomous Coding Agent Demo in anthropics/claude-quickstarts. The first session is run by the initializer agent, the agent that sets up the project before any features are implemented. It is generating 200 detailed test cases, and that takes significant time. The README puts this step, which writes `feature_list.json`, at several minutes.

To confirm that the agent is working, watch for `[Tool: ...]` output. If those lines are appearing, the agent is active and the wait is expected.